**Interview question: reconcile two rate limit responses**

*Prompt for the candidate.* You have two example responses from Claude Platform's Rate Limits API. The organization endpoint, `/v1/organizations/rate_limits`, lists one model group labeled "Claude Opus 5.5" (`id` `rlt_01NwFawrTvAijwqn8AjKVBPS`) and another labeled "Claude Opus 4.x" (`id` `rlt_016qriyigbdebqkzhMujdHkX`). Both show `requests_per_minute` 4000, `input_tokens_per_minute` 10000000 and `output_tokens_per_minute` 800000. The default response of `/v1/organizations/workspaces/{workspace_id}/rate_limits` includes this entry, shortened here by dropping `group`:

```json
{
  "workspace_id": "wrkspc_01JwQvzr7rXLA5AGx3HKfFUJ",
  "rate_limit_id": "rlt_01NwFawrTvAijwqn8AjKVBPS",
  "type": "workspace_rate_limit",
  "models": ["claude-opus-5-5", "claude-opus-5-6"],
  "limits": [
    { "type": "requests_per_minute", "value": 1000, "org_limit": 4000, "source": { "type": "workspace" } },
    { "type": "input_tokens_per_minute", "value": 500000, "org_limit": 10000000, "source": { "type": "workspace" } }
  ]
}
```

Which organization entry does it belong to, and what limits apply to this group in the workspace?

*A strong answer.* The figures can't identify the entry, because the two Opus groups are separate entries that happen to show the same numbers in this example. A workspace entry has no `id` of its own, unlike an organization entry of type `rate_limit`. Its `rate_limit_id` here equals the `id` of the "Claude Opus 5.5" entry, and the `group` object and `models` list of the two agree.

The workspace overrides two limiters: 1000 requests and 500000 input tokens per minute. Overrides are set per limiter type, so the missing `output_tokens_per_minute` is inherited, at 800000.

*Warning signs.* The candidate treats the absent limiter as uncapped, or quotes 4000, 10000000 and 800000 as fixed figures for every organization, when they come from a single sample response.